A redraft built on a rule that is no longer in force would change a policy for the wrong reason, so Anthropic's regulatory-legal plugin has Claude check the rule's currency first. The check follows the same rule-status pattern that policy-diff uses, and when verification fails, Claude is told to show the `⚠️ RULE STATUS UNVERIFIED` banner with its output. This step sits in the policy-redraft skill of the anthropics/claude-for-legal GitHub repository.